**Project attachments in the Claude Compliance API**

A Claude project can have two kinds of attachments: files and project documents. The Claude Compliance API lists both through one endpoint, List project attachments:

```
GET /v1/compliance/apps/projects/{project_id}/attachments
```

A call returns the files and project documents attached to the project that `project_id` names, together with the ID of each.

The response body has three top-level fields. `data` is an array of attachments, `has_more` is a boolean that says whether more records exist beyond the current result set, and `next_page` is a string or null. The entries of `data` are sorted chronologically by `created_at`, and `id` breaks the tie when two attachments share a timestamp.

Each entry is either a `ProjectFile` object or a `ProjectDoc` object. Because both kinds share one array, every entry carries a discriminator, a field whose value identifies the kind of object. That field is `type`. The value `"project_file"` marks a binary file, and `"project_doc"` marks a plain text document.

A `ProjectFile` has seven fields:

| Field | Content |
|---|---|
| `type` | `"project_file"` |
| `id` | File identifier, such as `claude_file_abcd` |
| `created_at` | Creation timestamp in RFC 3339 format |
| `filename` | Display name, such as `document.pdf` |
| `md5` | String or null |
| `mime_type` | String |
| `size_bytes` | Number or null |

These fields are a reference to the file. The bytes of the file come from a separate download endpoint.